A wrong figure in a report that an event planner prepared with Claude reached his client before he noticed it. His first resolution is to read everything more carefully next time.

Anthropic's Education Report "How people check Claude's work" describes a different response. Across interviews with 129 Claude Academy participants, it recorded 18 meaningful accounts of missing an error Claude had made. Half of the people who told such a story said it changed how they work today, because seeing the mistake taught them how to look for future ones. They did not check harder, and they did not become experts in a new field overnight. They restructured their workflows and refined their discernment toolkit, the set of practices they use to validate Claude's work.

The planner can do the same by changing his process, for example by approving each step of a task.